**Viewing an organization's Claude Tag Bundles**

An organization that wants to review its Claude Tag Bundles, the objects that hold things such as Plugins and GitHub repository access, can fetch them sorted by `created_at` with the most recent at the top. The result leaves out one kind: any Bundle that Claude Tag manages for itself. In Anthropic's beta Organization API the endpoint is called List Bundles:

```
GET /v1/organizations/claude_tag/bundles
```